"Almost never stored" describes two failed-upload responses in the Claude Plugins API, for Create a plugin and Create a version alike. One is the not-found response: confirm the IDs in the request, rule out its other causes, and when nothing fits, handle it like a `5xx` by finding out whether the upload was stored. The other is the conflict response, where a taken name may come from a plugin that your own prior attempt made, so look at that first. These are `404` and `409`, the latter with `plugin_name_taken` in the name case.